**Q: I ran a solo frontier agent against an orchestrator-plus-workers team in Claude Managed Agents once and got a nice cost ratio. Can I put that number in my proposal as the expected saving?**

Present it as one sample only. Token volumes vary from run to run, so the solo/split ratio (the solo agent's bill divided by the team's bill) describes that particular pair of runs. The Claude Cookbook orchestrator-pattern notebook labels its own printed figure as the ratio "on this pair of runs". What stays stable is the cost structure: with the verification standard matched, the team's reading happens in parallel worker threads billed at the cheap rate, while the solo agent reads serially at the frontier rate. Build the proposal on that structure.